Recruiting, onboarding, performance management, policy guidance and compensation analysis are the people operations tasks that one Anthropic plugin is built to help with. Its main target is Cowork, the agentic desktop application from Anthropic, but someone working in Claude Code can use it as well. That plugin is human-resources, titled "HR Plugin" in its README, and it is published in the GitHub repository anthropics/knowledge-work-plugins.